Before a rock-climbing gym adds an assistant to its member app, the owner asks the developer a plain question: how was this model tested for safety, and who decided it was ready to release? The developer has only found a table of prices and token limits.

The answer is in the system card, a document Anthropic publishes for the model. The Claude Haiku 5.5 system card records the safety evaluations and the deployment decisions for that model. It is available at https://www.anthropic.com/document/claude-haiku-5-5-system-card.

Its name is easy to confuse with the system prompt, which is a different publication containing the instructions Claude Haiku 5.5 uses on claude.ai and the Claude apps. For the gym owner's question about `claude-haiku-5-5`, the developer should send the system card link. It covers Claude Haiku 5.5 specifically, which is the model the member app will call.